**Q: Our Claude apps gateway replicas need more Postgres connections than the database has left. Should I just shrink the pool?**

Shrinking the pool is one of three options for the Claude apps gateway:

- **Database**: raise its `max_connections`.
- **Replicas**: run fewer, or have your orchestrator start fewer extra replicas in a rolling update.
- **Pool**: lower `store.max_connections`, the per-replica limit, which defaults to five.

Be careful with the last option when spend limits are on. The pool must stay large enough for each replica's load, or spend checks can time out while waiting for a connection. When that happens, the gateway logs this message:

```text
spend check failed: spend precheck timed out
```